**Q: I've been hunting for one universal set of connection instructions that works for every remote MCP server with Claude. Where is it?**

Connection instructions are written per server, so look to the server's provider instead. Each company that deploys a remote MCP server (a server giving remote access to services and tools through the MCP protocol) supplies the instructions for its own server. The shared piece on the Claude API side is the Anthropic MCP connector API. Before connecting a given server to Claude, get two things: that server's documentation and the necessary authentication credentials. Then follow the company's instructions. As with any third-party server, connect only if you trust it and have reviewed its security practices and terms.